**Which MCP method sends a form with pre-filled values? I can't find a separate one.**

SEP-1034 did not define one. That Model Context Protocol proposal, created on 2025-07-22 and now Final, considered a separate request type for forms with defaults and rejected it on the grounds that it would fragment the API. Elicitation, the mechanism by which a tool asks the user for information on demand, kept its `elicitation/create` request, and pre-filled values travel as an optional `default` on each property:

```typescript
const response = await client.request("elicitation/create", {
  message: "Configure email reply",
  requestedSchema: {
    type: "object",
    properties: {
      recipients: {
        type: "string",
        title: "Recipients",
        default: "alice@company.com, bob@company.com"
      }
    }
  }
});
```

Protocol changes made after the SEP was finalized are found in the current MCP specification.